The legal-clinic `deadlines` skill in Anthropic's claude-for-legal repository instructs Claude not to compute or verify due dates, leaving that computation with the student and supervisor. What it applies is a "sanity band", a rough plausibility check against typical ranges for the filing type, meant to catch gross errors in the student's own math. The band runs only on a concrete date. If the student has not done the math yet and enters `[VERIFY]`, the entry is written as:

```
due: [VERIFY]
```